**We're thinking about building our team's long-term Claude Code workflow around the advisor. How do I turn it on from the command line, and which models can I pick?**

A long-term plan shouldn't rest on it: the advisor in Claude Code is deprecated and turns off starting in January 2027.

Until then, the `--advisor <model>` flag enables the server-side advisor tool for one session:

```bash
claude --advisor opus
```

The value can be one of the model aliases `fable`, `opus` or `sonnet`, or a full model ID. Choosing `fable` works only if you have Fable access. When the `advisorModel` setting already names a model, the flag takes precedence over it for that session.